A developer planning a Claude API integration may assume the first step is always to generate and store a secret. That step can turn out to be unnecessary, since some authentication methods on Claude Platform involve no key at all. For those who do choose key-based access, the credential is the Developer API key, created in the Claude Console and read by the SDK and the CLI from `ANTHROPIC_API_KEY`.